Matching a tool's output to the call that requested it takes one shared identifier. Claude's call is a `tool_use` block with `id`, `name` and `input`, placed in an assistant message after the user's question. The output goes in a later user message as a `tool_result` block, repeating that identifier in `tool_use_id`. In Python:

```python
messages = [
    {"role": "user",
     "content": "Will product MUG-7 sell out before a reorder lands?"},
    {"role": "assistant", "content": [{
        "type": "tool_use",
        "id": "toolu_01D7FLrfh4GYq7yT1ULFeyMV",
        "name": "get_record",
        "input": {"id": "MUG-7"},
    }]},
    {"role": "user", "content": [{
        "type": "tool_result",
        "tool_use_id": "toolu_01D7FLrfh4GYq7yT1ULFeyMV",
        "content": "stock: 140, sales by week: 20, 35, 61, "
        "suppliers: SUP-2, SUP-5",
    }]},
]
```

Sent to the Messages API with `model="claude-opus-5-6"` and `max_tokens=16000`, plus any thinking blocks from Claude's first response, this is the conversation shape used for interleaved thinking.